**Q: Does the report from S&P Global's earnings preview skill tell readers it was made by AI? What's printed at the bottom?**

It does. The footer in the report template for the earnings-preview-beta skill, part of the S&P Global plugin in the anthropics/financial-services repository, carries the disclaimer "Analysis is AI-generated — please confirm all outputs." Beneath it, a second line credits the data to S&P Capital IQ and Kensho and gives the date:

```html
<div class="page-footer">
  <div class="footer-disclaimer">Analysis is AI-generated — please confirm all outputs</div>
  <div class="footer-meta">Data: S&P Capital IQ, Kensho | [Month Day, Year]</div>
</div>
```

The same disclaimer wording also appears at the top of the cover page and at the top of the appendix.